Marisol leads marketing for a language school and has a loose list of paid-search chores covering both Google and Microsoft. Some involve competitors, some involve ad text, and some involve new campaigns. She does not want to work out which tool suits each chore, and she wants the final say on edits.

In the Adspirer Search Ads plugin for Claude, the `adspirer-search-agent` skill fills the coordinating role. It coordinates Google and Microsoft paid-search tasks and preserves brand context. It routes work to the focused Adspirer skills, a set that in this plugin includes `adspirer-search-campaigns`, `adspirer-search-competitors` and `adspirer-search-creative`. Approval comes before changes, which means Marisol signs off on an edit before it is made.